A farmer who speaks Kannada receives a long court order in English and cannot follow it. Even a perfectly accurate English summary would not help her. The WhatsApp helpline from Adalat AI, built on the Claude API, addresses both the length and the language. Claude's role in it is summarization and translation. Court orders are often lengthy, written in formal English legal jargon and impenetrable to non-lawyers, so Claude condenses them into clear, actionable takeaways and translates those into the language the user chooses. At the time of Anthropic's case study, the available languages were English, Hindi, Kannada and Malayalam. Adalat AI selected Claude Sonnet 4.5 and Haiku 4.5 after evaluating multiple models.